Fatima's analytics team runs Claude Code through Google Cloud. She read about a Claude Code capability for searching among tools, but a teammate insists it is switched off for anyone on their provider.

The teammate's information is out of date. The capability is tool search, and Claude Code 2.1.221 (August 4, 2026) re-enabled it on Google Vertex AI for Claude 4.5-generation and newer models.

Two conditions decide whether the change reaches Fatima's setup. Her Claude Code must be 2.1.221 or later, which she checks with `claude --version`. The model she uses on Vertex AI must also be from the Claude 4.5 generation or newer, because the re-enablement did not cover models from earlier generations.